**What a proposal with observable behavior needs before Final in MCP**

Final status is out of reach for some Model Context Protocol (MCP) proposals until a particular piece of work exists. When a Specification Enhancement Proposal (SEP) is Standards Track and its protocol behavior is observable, that piece is a conformance scenario. Contributors can write such scenarios as a way to help the project, and they belong in the `modelcontextprotocol/conformance` repository on GitHub.